**Q: If I hand Claude my scribbled calculus notes, do I get a rough transcription that I still have to lay out myself?**

You get more than a transcription. When you upload handwritten math notes and ask for textbook-style course materials, Claude generates a complete LaTeX document that is ready to print as a PDF. The output includes professional formatting, colored boxes, typeset formulas and typography ready to put in front of students. In Claude Academy's calculus example, a professor's integration notes became a chapter on Integration Techniques, with the handwritten content converted to proper LaTeX and arranged in the colored boxes that the professor had asked for. If you want further design elements afterward, such as margin notes, you can request them in the same conversation.